**`MAX_THINKING_TOKENS` in Claude Code**

`MAX_THINKING_TOKENS` is an environment variable that takes precedence over Claude Code's `alwaysThinkingEnabled` setting for one session. A value of `0` turns extended thinking off, under the same limits as `alwaysThinkingEnabled: false`: no effect on models that always think, such as Opus 5.5, Sonnet 5.5, Haiku 5.5 and the Fable models, and on third-party providers Claude Code only omits the `thinking` parameter. A positive value turns thinking on even when the key is `false`. On adaptive-reasoning models the number itself is ignored.